**Question:** I'm provisioning secrets for the service that manages our Claude Platform OAuth linked customers (beta). Can someone list which credential goes with which job?

**Answer:** There are three, split by task:

- **Checking a customer's status, or using the unlink endpoint:** your app's operator service account, with an access token from Workload Identity Federation. The token must come from a federation rule with the `workspace:developer` scope, which is the default.
- **Unlinking through `auth.claude.com`:** your app's client authentication. Anthropic's samples use a client assertion, a JWT for your app's **Expected audience**.
- **Reading usage from your back end:** an Admin API credential.

The two ways to unlink differ, so pick the route first and provision the matching credential.